**Keeping a refusal from becoming a `200`**

A refusal that reaches the MCP SDK turns into a `200` tool result, and Claude won't start sign-in. An Express server in TypeScript on `@modelcontextprotocol/sdk` over Streamable HTTP avoids this by returning early. With `authed` set from validating the extracted bearer token and `WWW_AUTHENTICATE` holding the challenge, the order is:

```ts
if (!authed && callsProtectedTool(req.body)) {
  res.status(401).set("WWW-Authenticate", WWW_AUTHENTICATE).json({
    error: "invalid_token",
    error_description: "Authentication required for this tool",
  });
  return;
}

const transport = new StreamableHTTPServerTransport({
  sessionIdGenerator: undefined,
  enableJsonResponse: true,
});
const mcp = buildMcpServer(authed ? "demo-user" : null);
await mcp.connect(transport);
await transport.handleRequest(req, res, req.body);
```

The `if` block is the lazy-authentication gate of the example `POST /mcp` handler.